`handleLanguageChange` is the change handler for the speaking-language `<select>` in the Zoom plugin's React `LiveTranscription` example. The dropdown lists six `LiveTranscriptionLanguage` values: English, Spanish, French, German, Chinese and Japanese. When the selection changes, the handler casts the value to `LiveTranscriptionLanguage`, saves it in state, and passes it to `setSpeakingLanguage` on the Zoom Video SDK for Web transcription client.

```typescript
const handleLanguageChange = async (e: React.ChangeEvent<HTMLSelectElement>) => {
  const language = e.target.value as LiveTranscriptionLanguage;
  setSpeakingLanguage(language);
  await transcriptionClient.setSpeakingLanguage(language);
};
```